Every time Yesenia Abdullah's internal tool grants a colleague more spending room, the tool posts its own message in the team chat, and the colleague also receives an email from Anthropic. People ask her why they hear about it twice. The email comes from the Claude API's Approve Spend Limit Increase Request endpoint: when a spend limit increase request is approved through it, Anthropic emails the requester unless the optional boolean body parameter `suppress_notification` is set. Her tool can send:

```json
{
  "amount": "50000",
  "period": "monthly",
  "suppress_notification": true
}
```

Leaving the parameter out keeps the default behavior, in which the requester gets Anthropic's email about the approval.